**If a CA gets revoked on a Claude Enterprise MCP tunnel, there's a grace period while the installs catch up, isn't there?**

No, the effect is immediate. As soon as a certificate authority (CA) is revoked, requests fail on any install of the tunnel that still uses it. The failures continue until one of two things happens: an Owner adds that CA to the tunnel again, or you replace the CA.

For example, if two clusters run the tunnel and only one has moved to a certificate from the new CA, revoking the old CA breaks requests on the other cluster. The replacement procedures accordingly place revocation after the new certificate is in service and a tool-call test has passed.